**Q: Claude Tag API: which writes can I retry blindly?**

All of them except creating a Bundle. In the Claude Tag API (beta, Claude Enterprise organizations only), every other change is safe to repeat, because the second request leaves the resource in the state that the first one produced.

Attaching a Bundle is a good example. If you send the same attach request again, the API answers `200` and returns the Bundle target that already exists. A Bundle target is the record of that attachment, and its ID starts with `btgt_`.

Safe doesn't always mean a `200`: a repeated `DELETE` returns `404`, and re-adding a credential or domain entry returns `409`. The exception, creating a Bundle, produces a second Bundle when repeated.